Some teams building on Claude Managed Agents (beta) must provision their agents programmatically, and Java code can do that. Placement is the thing to get right: in production the work happens during setup, the resulting agent ID is stored, and request-handling code only uses that ID to open sessions. Because agents are persistent, nothing calls for repeating the creation per request. The Anthropic Java SDK method that this rule governs, and that stays out of the request path, is `client.beta().agents().create()`.